Files ending in `.lua` are covered in Claude Code by a plugin that supplies code intelligence and diagnostics through a Lua language server. A developer checking which of Anthropic's plugins handles that extension will find it named as the supported extension in the README of lua-lsp, a plugin kept at `plugins/lua-lsp` in the GitHub repository anthropics/claude-plugins-official. No other extension appears in that list.